**`Not logged in` in a Claude Code background session**

`Not logged in` can appear in a background session in Claude Code's agent view (a research preview, opened with `claude agents`) even while interactive sessions authenticate normally. First confirm that you have run `/login` or configured an API key. Then stop the supervisor, the background service that hosts the sessions:

```bash
claude daemon stop --any --keep-workers
```

Within about a minute of stopping it, run `claude agents` in your shell to start a fresh supervisor. Finish by running `claude respawn <id>` to restart the affected session, and resend your message.